**Worked example: reading one spend limit increase request from the Claude API**

The Claude API endpoint `GET /v1/organizations/spend_limit_increase_requests` returns request objects in an array named `data`. This walkthrough reads the object in the endpoint's example 200 response from the outside in.

*The outer layer.* The object's `type` is `"spend_limit_increase_request"`, its `status` is `"approved"`, its `period` is `"daily"` and its `resolution` is `{"type": "decision"}`. The remaining top-level fields are `id`, `created_at`, `resolved_at`, `actor`, `resolved_by` and `spend_summary`.

*The people.* Both `actor` and `resolved_by` have the same shape in the example:

```json
{
  "deleted": true,
  "email_address": "email_address",
  "name": "name",
  "type": "user_actor",
  "user_id": "user_01WxYzAbCdEfGhJkMnPqRsTu"
}
```

Each has the `type` `"user_actor"`, and `user_id` holds a `user_...` ID.

*The summary.* Inside `spend_summary` are nine fields: `actor`, `amount`, `auto_raise`, `currency`, `period`, `period_to_date_spend`, `scope`, `source` and `spend_limit_id`. The example gives `currency` as `"USD"`. The quotation marks around `"50000"` for `amount` and `"12050.5"` for `period_to_date_spend` show that these two values are strings and not JSON numbers.

*The innermost objects.* The `auto_raise` object looks like this:

```json
{
  "expires_at": "2019-12-27T18:11:19.117Z",
  "reverts_to": {
    "amount": "50000",
    "type": "amount"
  },
  "spend_limit_increase_request_id": "spend_limit_increase_request_id"
}
```

Its three fields are `expires_at`, `reverts_to` and `spend_limit_increase_request_id`. The neighboring `scope` and `source` objects each appear with a `type` of `"user"` and a `user_id`.